The finance analyst at a childcare-center newsletter service is reconciling costs and suspects a reporting fault: one daycare group shows plenty of Claude activity, yet the company's spending on that group hasn't grown.

This pattern is what customer-paid traffic looks like in Linked billing, a Claude Platform OAuth beta feature. On the operator's User profiles page in the Claude Console (https://platform.claude.com/customers/user-profiles), a request billed to a linked customer is counted in **Requests** and **Tokens** but not in **Your spend**.

The counts rise because each request names the daycare group's user profile in the `anthropic-user-profile-id` header, which attributes usage to that profile whoever pays. The charge goes to the group's Claude organization because the request set `billing_policy` to `{"type": "billing_policy", "bill_to": "user_profile"}`. The page refreshes about once an hour, and a request can take a few hours to appear.